**What's `inline-tools-2026-09-15` for?**

*Found it in a codebase I inherited. No comments.*

It's a Claude API beta header. It is required when a request sends a tool definition inside a `tool_addition` block of a mid-conversation system message, meaning a `{"role": "system"}` message appended to an ongoing conversation. That lets an application add a tool, or change a tool's definition, without editing the tools it originally sent. Editing those definitions directly would invalidate the entire prompt cache.

Before relying on it, check the limits. The model must support mid-conversation system messages (Claude Sonnet 5 does not), and the platform must accept the header. Even then, a `tool_addition` can still cause a prompt cache miss in some cases.